**"No subagents for Q&A bots" — even when a question needs a dozen PDFs?**

*I took that as absolute for Claude Managed Agents.*

It isn't. A Q&A-style agent (beta) may delegate one source-heavy question's reading to copies of itself, through a roster whose only entry is `{"type": "self"}`. The copies read; they don't redo or grade the answer. Disable dynamic workflows, and leave any sentence about starting a workflow run out of the `system` prompt. In the Python SDK, pass this to `client.beta.agents.create`:

```python
multiagent={"type": "multiagent_20261001",
            "subagents": {"type": "enabled", "predefined_agents": [{"type": "self"}]},
            "workflows": {"type": "disabled"}},
```

Workflows remain on only when a question spans hundreds of documents, a scale that a workflow run handles better than a roster.